A transit planner keeps pasting Claude's tables into another program just to see ridership as a chart. He wants the picture to appear in the reply itself.

The Claude for Government setting for this is **Inline visualizations**, under **Product availability** on the **Config** page in the admin portal. It lets Claude draw interactive charts, diagrams, and question forms in its replies without asking first. It is off by default and applies to Claude Desktop 19.9903.0 or later, so his tenant administrator or organization owner has to turn it on.

The drawings run on the member's computer, can include links, and have no network access by default. At most they can reach cdnjs, jsDelivr, unpkg, esm.sh, and Google Fonts. Each of those is reachable only if **Allowed network hosts**, the list of hostnames that tools may reach, allows it.